**`effortSlider:decreaseEffort`, `effortSlider:increaseEffort` and `effortSlider:toggleUltracode`**

These three actions belong to Claude Code's `EffortSlider` keybinding context, which covers the slider that `/effort` opens when run with no arguments. `effortSlider:decreaseEffort` (default Left) moves the slider to the next lower effort level, and `effortSlider:increaseEffort` (default Right) moves it to the next higher one. `effortSlider:toggleUltracode` (default Tab) turns ultracode on or off for this session, when the slider offers it. Each of the three requires Claude Code v2.1.284 or later.